Whether an MCP server shows up under its name in Claude Code's exported telemetry follows the current connector directory, as of version 2.1.323. That release of Anthropic's coding tool brought the list of servers reported by name into line with the directory as it currently stands. The exports affected by this change are Claude Code's OpenTelemetry exports.